**Rolling back to the last safe state mid-stream**

An agent built on the Claude Agent SDK may hit a problem partway through a turn, and you may want its tracked file edits undone at once. One variable is enough for this. Each time your app's prompt starts a turn, replace the variable's value with that user message's UUID, discarding the older checkpoint. On trouble, pass the value to `rewindFiles()` in TypeScript or `rewind_files()` in Python, then exit the loop. Since the rewind happens during the stream, no session ID is needed. This approach is called "checkpoint before risky operations."